**We compare production exports against the ERP every morning and I've always just reported the mismatch count. What does Claude for Manufacturing suggest instead?**

The shared file `absent-is-not-zero.md` in Anthropic's Claude for Manufacturing plugin calls a bare count such as "35 mismatches found" true and useless. Its made-up example of a better report reads:

> "Production and the ERP agree on 412 of 447 work orders. The other 35 are all from 1–3 September, which the production export does not cover yet — so this is a window gap, not a data problem. Re-run after tonight's export."

That version says how many work orders agree, explains that the rest fall on dates the export has not reached, and gives a next step: re-run once the next export lands.